Amara maintains the security server at an architecture firm, and the firm plans to have it rule on staff prompts to Claude. She raises two questions in the design review: whether the incoming requests carry a signature, and whether the firm has any say in what happens when a check fails.

Both points are covered in Anthropic's August 5, 2026 announcement of inference hooks, the beta feature for Enterprise organizations that holds each governed prompt for an allow or deny verdict from the organization's AI security server. Anthropic states that requests are signed and that failure handling is configurable. Amara's server would therefore receive signed requests, and the firm can configure how failures are handled. These points matter to her because each governed prompt across claude.ai, Cowork, and Claude Code waits on her server's verdict.